When the context window resets, facts that Claude was working with are lost unless they were recorded somewhere. Claude Platform offers a place for recording them and reading them back afterward, and using it does not alter how any other tool in the `tools` array behaves. That independence is why it can be added alongside any other tools. The Anthropic-provided tool that fills this role is the memory tool.